**Tying migration judgments to specific files**

Before a language migration is approved, three questions need firm answers: whether the move preserves the structure or requires a redesign, how much verification will cost, and whether the existing tests survive. Anthropic's Claude Code Migration Kit requires every answer to finish with a single committed line listing the files that drove the decision. An answer that names no files does not count, since "a call without file paths is no call." The requirement is written into the kit's feasibility prompt, number 00.